**Incident write-up: a refactor that dropped the container id (Claude API, Go SDK)**

*Background.* An order-support service uses programmatic tool calling, the arrangement in which a custom tool lists Claude's code execution tool as an allowed caller. Its `Tools` slice holds two neighbors: `{OfCodeExecutionTool20260120: &anthropic.CodeExecutionTool20260120Param{}}`, and an `{OfTool: &anthropic.ToolParam{...}}` named `lookup_order` with `AllowedCallers: []string{"code_execution_20260120"}`. The tool's `anthropic.ToolInputSchemaParam` requires a string `order_id`, and `InputExamples: []map[string]any{{"order_id": "A-1001"}}` gives Claude a sample input.

*What happened.* A refactor routed every request through one shared builder. First requests still succeeded, and pending `lookup_order` calls arrived as `anthropic.ToolUseBlock` values. The API rejected the request that returned the results.

*Cause.* The builder never set `Container`. After a pending programmatic call, the next request must pass the container id, and the API rejects a request without it.

*Second defect found while fixing the first.* The builder also appended a text reminder to each user message. The user message that answers a pending programmatic call may hold `tool_result` blocks only, so the reminder broke a second requirement.

*Fix.* The follow-up now passes the id through the `OfString` variant of the container union and skips the reminder. In the code below, `tools` is the slice described above, `history` is the earlier messages, and `results` is a user message that contains nothing but `tool_result` blocks.

```go
next := anthropic.MessageNewParams{
    Model:     "claude-opus-5-6",
    MaxTokens: 16000,
    Container: anthropic.MessageCreateParamsContainerUnion{
        OfString: anthropic.String(response.Container.ID),
    },
    Tools:    tools,
    Messages: append(history, response.ToParam(), results),
}
```